The Android Meeting SDK skill in the Zoom plugin for Claude, a partner-built plugin kept in the anthropics/knowledge-work-plugins GitHub repository, describes three high-level scenarios for Android apps that embed Zoom meetings. They are a field-service meeting embed, a branded healthcare consult, and a training/coaching session app. These scenarios are listed in the file `skills/meeting-sdk/android/scenarios/high-level-scenarios.md` inside the plugin's directory.